**Existing responses reveal whether stale reasoning is being rejected**

The responses production already receives can confirm whether the Claude API enforces the preserved-thinking check, the match between a replayed `thinking` block and the conversation behind it. Some requests returning a 400 from the check is one signal. The opposite signal is a request that succeeded although blocks failed, possible on models like Claude Fable 5.1 or Claude Haiku 5.5. It is visible when only the beta header `thinking-binding-controls-2026-08-01` is added, and each failed block then produces a `thinking_mismatch_allowed` entry.